**The Development Partner Program and Anthropic's training default**

The Development Partner Program is a voluntary opt-in that changes one default for an organization that joins. By default, Anthropic does not train its models on data generated through its commercial products, such as Claude for Work and the Claude API. By enrolling in the program, an eligible organization allows Anthropic to use its Claude Code sessions to improve Anthropic's services, including for model training.